A ski resort group's backlog contains a ticket titled "mirror all Claude data to our storage," with no stated reason. The developer assigned to it only needs recent events and chats for an internal lookup page.

With Claude Platform's Compliance API, a separate export-and-archive copy is needed only when data must outlive its retention period or its deletion. The cases are:

- a horizon beyond 6 years for activity metadata or local session transcripts
- a content-retention policy or finite custom conversation retention period shorter than the need
- chat content or remote session transcripts that must survive deletion, as under a legal hold
- Claude Tag session transcripts that must be retained
- a workflow that might hard-delete content through the API

None of these describes the lookup page. The developer should fetch data directly from the API on demand and avoid maintaining a parallel copy.